**Recall and precision as a reason to skip prompt-based citing**

A team deciding how to get references out of Claude can either write prompt instructions for citing or use a built-in mechanism. On citation quality, the reported evidence favors the built-in route. The authors of the Claude Cookbook's Citations notebook found while testing that prompt-based techniques were outperformed on both recall and precision. The mechanism that did better is the Claude API's citations feature, which all current Claude models support and which is enabled on a document with `"citations": {"enabled": True}`.